**Daily bookends (Claude Academy use case)**

"Daily bookends" is a Claude Academy use case built on Claude Cowork. It sets up two pieces of writing that frame a workday: a one-page briefing that starts the morning and a wrap that closes the evening. The briefing covers what's on fire, what's due, who's waiting and what to do first, while the wrap records what got done, what slipped and what tomorrow opens with. Claude Academy lists the use case as taking about 10 minutes.